# Replace, Not Merge: What `with_options()` Does to `open_telemetry` in the Anthropic Python SDK

OpenTelemetry behaviour in the Anthropic Python SDK is held in one client option, `open_telemetry`. Its value is either `False`, meaning that the client emits no spans, or a dict with keys such as `tracer_provider`, `traces` and `conversation_id`. Because several settings share one option, it matters how that option is overridden.

Suppose a client selects its own tracer provider (here `provider`, an OpenTelemetry `TracerProvider`) and asks for content to be recorded in spans through `content_mode`, which sits inside `traces`:

```python
client = Anthropic(
    open_telemetry={"tracer_provider": provider, "traces": {"content_mode": "content"}}
)
```

Now one request needs a conversation ID. The method `with_options()` returns a copy of the client, and whatever is passed as `open_telemetry` becomes the copy's entire option. No merge with the original settings takes place. Two candidate values show the difference:

| Value passed | Keys in the copy's option |
|---|---|
| `{"conversation_id": "conv_42"}` | `conversation_id` only |
| `{**client.open_telemetry, "conversation_id": "conv_42"}` | the original client's keys, plus `conversation_id` |

With the first value, the chosen provider and the content mode are missing from the copy's option. The second value unpacks the current settings before adding the new key, so both carry over. That is the form to use:

```python
message = client.with_options(
    open_telemetry={**client.open_telemetry, "conversation_id": "conv_42"}
).messages.create(
    model="claude-opus-5-6",
    max_tokens=1024,
    messages=[{"role": "user", "content": "Hello, Claude"}],
)
```

Since the ID is set on the copy, it applies to this `claude-opus-5-6` call, which is made through that copy. Any later `with_options(open_telemetry=...)` override should likewise begin from `client.open_telemetry`.